**Q: Claude Desktop wants me to verify a host key for my SSH connection. Where do I get the real fingerprint to compare?**

If someone else manages the remote machine, ask them for its host key fingerprint. If you manage it and it runs Linux or macOS, run this on the machine, at its console or over a connection you already trust:

```bash
ssh-keygen -lf /etc/ssh/ssh_host_ed25519_key.pub
```

If you were shown an ECDSA or RSA key, replace `ed25519` with `ecdsa` or `rsa`. Use the machine named in Claude Desktop's dialog or the `ssh` message, which can be a jump host. The host key proves which machine you're reaching, so if the fingerprints differ or you can't check them, don't connect: something may be intercepting the connection.